Jonas, a student building a debate-club bot, needs the part that answers when the host asks it to turn its microphone on, along with the lines that belong at the top of the file.

The Mute Bot example in the Zoom plugin's Windows Meeting SDK guide (anthropics/knowledge-work-plugins) opens like this:

```cpp
#include <windows.h>
#include <cstdint>
#include <meeting_service_components/meeting_audio_interface.h>
#include <iostream>

using namespace ZOOM_SDK_NAMESPACE;
```

Its listener, `MuteBotAudioListener`, inherits `IMeetingAudioCtrlEvent` and overrides four callbacks: `onUserAudioStatusChange`, `onUserActiveAudioChange`, `onHostRequestStartAudio` and `onMuteOnEntryStatusChange`. The third handles the host's request:

```cpp
void onHostRequestStartAudio(IRequestStartAudioHandler* handler) override {
    std::cout << "[AUDIO] Host requested unmute - auto accepting" << std::endl;
    if (handler) {
        handler->Accept();  // Automatically accept host request
    }
}
```

The SDK passes in a handler for the request, and `Accept()` runs only when that pointer is non-null.